# Worked example: looking up a Message Batch on Google Cloud (Anthropic managed)

An engineer accesses Claude through Google Cloud in the Anthropic managed setup and wants the current state of one Message Batch. The operation is Retrieve a Message Batch, a **GET** on `/v1/messages/batches/{message_batch_id}` that answers with a `BetaMessageBatch` object.

On this platform the URL is built in layers. It starts with the host `claude.googleapis.com`, continues with the project, the location `global` and the workspace ID, and then places the endpoint's own path after `/invoke`. For credentials, the engineer lets `gcloud auth application-default print-access-token` supply an access token and sends it as a bearer token.

```bash
curl https://claude.googleapis.com/v1/projects/$ANTHROPIC_GOOGLE_CLOUD_PROJECT/locations/global/workspaces/$ANTHROPIC_GOOGLE_CLOUD_WORKSPACE_ID/invoke/v1/messages/batches/$MESSAGE_BATCH_ID \
    -H 'anthropic-version: 2026-10-21' \
    -H "Authorization: Bearer $(gcloud auth application-default print-access-token)"
```

Three variables must be set first: `ANTHROPIC_GOOGLE_CLOUD_PROJECT`, `ANTHROPIC_GOOGLE_CLOUD_WORKSPACE_ID` and `MESSAGE_BATCH_ID`. Because the workspace is part of the path, this request has no workspace header.

To see the shape of a successful reply, the engineer consults the endpoint's example 200 response, which was produced for `api.anthropic.com`. Its `type` is `"message_batch"` and its `id` identifies the batch. It has the timestamp fields `created_at`, `expires_at`, `ended_at`, `cancel_initiated_at` and `archived_at`, along with `processing_status`, `request_counts` and `results_url`.

The engineer can rerun the same command to wait for completion, since the endpoint is idempotent. The batch object does not hold the results, so accessing them means requesting the URL in `results_url`.